Atlas is the name of one component included in the Timebase Atlas plugin on the Claude marketplace, a plugin for Timebase Atlas, which its listing describes as a knowledge graph for industrial data. Under "What's included", the listing places the label "Sends data to another service" beside Atlas. The component appears separately from the plugin's task components, such as build-domain and query-atlas.